**How to answer tool calls in a Managed Agents session with async tools**

In Claude Managed Agents (beta, header `managed-agents-2026-04-01`), async tools let the agent continue while its tool calls are open. Your client's job is to answer each call when that call's event shows up.

1. **Keep an event stream open.** The signal to act is the tool call's own event. `session.status_idle` is unreliable for this purpose, because ongoing work keeps the session `running`, and neither an idle event nor a webhook is guaranteed for the call.
2. **Run allowed custom tools.** On `agent.custom_tool_use`, if the call is allowed, start the tool and go on reading the stream. When the tool finishes, send `user.custom_tool_result`.
3. **Review calls that ask for permission.** An `agent.tool_use`, `agent.mcp_tool_use`, or `agent.custom_tool_use` event with `evaluated_permission` set to `ask` needs a decision. The field is `evaluatedPermission` in Java and PHP and `EvaluatedPermission` in C# and Go. Continue reading the stream during the review, then send `user.tool_confirmation` with the decision.
4. **Send answers as soon as they are ready.** The session accepts them while it is `running`, in any order. One ordering rule exists: a custom tool call that needs confirmation must receive its confirmation ahead of its result, or the request fails with a 400 error.
5. **Don't batch.** The server can hold a call back until you have answered others, so waiting for more calls before replying can leave both sides waiting.

Before you ship, confirm that the client has a handler for every custom tool the agent has and for every call that can need confirmation.